# Timeline: from two Anthropic engineering posts to a Code with Claude take-home

The GitHub repository anthropics/cwc-long-running-agents packages patterns for keeping Claude agents productive over long tasks. Its README traces those patterns to two posts on Anthropic's engineering site.

**Nov 2025.** The first post is "Effective Harnesses for Long-Running Agents".

**Mar 2026.** The second post is "Harness Design for Long-Running Application Development".

**Code with Claude 2026.** The repository, titled "Harness Primitives for Long-Running Claude Agents", was built as the take-home for this event's Long-Running Agents station.

The take-home turns the patterns into a quality loop of three primitives. The first is a Default-FAIL contract, under which each criterion begins as `false` and stays that way until the agent has opened evidence. The second is a fresh-context evaluator, a separate agent with no Write/Edit tools. The third is an agent-maintained handoff, in which the agent records its own progress notes and commits to git so that a later session can continue cleanly. Beyond those three, the repository adds two operator-control hooks meant for a person who wants to watch or step in.

The event origin shapes how the README describes the project. It calls the files example ingredients and says they are not a turnkey harness. It also describes the repository as an event demo, states that it is not maintained, and says contributions are not accepted.